A dental-clinic booking vendor pushes builds to staging through an agent, and the staff have learned to open a second chat for release notes, since the first one sits busy until the push completes. Async tools in Claude Managed Agents (beta, header `managed-agents-2026-04-01`) remove the need for that second chat.

Anthropic's async tools tutorial builds a client that does three things in one session. It starts the custom tool `deploy` the moment its call's event arrives, sends the agent another message in the meantime, and posts the result when the work is done. In Python:

```python
case "agent.custom_tool_use" if event.name == "deploy":
    threading.Thread(target=deploy, args=(event.id, event.input)).start()
    send_message("While that runs, draft the release note.")
```

Here `send_message` posts a `user.message` event, and the `deploy` function later sends `user.custom_tool_result`. The tool's definition stays as it is, but the session needs async tools turned on. The client skips permission checks, so use it only with tools on `always_allow`.